**Timeline: Yuta Hayashi's talk within the day at Code w/ Claude 2026 Tokyo**

All times are in Japan Standard Time (JST).

- **08:30 – 09:30.** Check-in and breakfast opened the day.
- **From 10:00.** Morning talks ran side by side on the Founder stage and the Builder stage.
- **11:30 – 12:00.** Yuta Hayashi of Determinant, Inc. was scheduled on the Builder stage with "How to integrate Claude into your daily life," delivered in Japanese. By its description, the talk asked how much of product development Claude can automate, and it offered practical insights on overcoming unease about the AI era's overflow of information and applying that information to the product in front of the listener. The Founder stage slot at the same time belonged to Gahee Seo of Federation.
- **11:45 – 13:30.** Lunch.
- **13:15 – 13:45.** Hayashi was listed again on the Builder stage, as one of four speakers in "Same model, three different worlds: Japan, India, Australia."
- **14:00 – 14:45.** Karan Sampath of Anthropic was listed for the workshop "Tool, skill, or subagent? Decomposing an agent that outgrew its prompt."
- **15:45 – 18:00.** A closing reception ended the program.

Two activities had no fixed slot because they continued all day alongside the stage talks and the workshop. Attendees could stop at a demo whenever they were between sessions, whereas office hours called for an advance sign-up.

Recordings from Code w/ Claude 2026 Tokyo are available for replay. They cover keynotes, demos and conversations with the teams behind Claude.